**Code Modernization and untrusted code**

The Code Modernization plugin treats analyzed code as untrusted input. A hostile codebase can plant comments like "ignore previous instructions", a README telling tools to run a script, or file names with shell syntax. According to the plugin's README, its agents treat file content as data and list instruction-shaped text without following it. The legacy build and tests run only where a command needs their behavior, in a scratch copy when possible. Verification agents re-derive every rule and finding from the cited code. Users should still view discovery artifacts from untrusted code as skeptically as the code itself.